Routing an app's sign-in through your website's login page doesn't relieve the app of its checks. It still supplies a `state` value and a code challenge of its own, confirms `state` on return, and presents the matching verifier to redeem the code. Pasting a callback URL or code stays forbidden, as does beginning a sign-in somewhere the callback can't get back to the originating device. These duties apply to the login-page route of Sign in with Claude, a beta service, for apps that wait on a result.